**Markdown instructions, scripts and examples in a custom skill**

Markdown instructions are the starting point for a custom skill for Claude. Write them first, in the skill's `SKILL.md` file, and add scripts only at the point where a step needs code. Alongside the instructions, include example inputs and the outputs you want from them. Those examples give Claude something concrete to match when it applies the skill.